A key from the session's organization is exempt from the `limited` cloud sandbox errors in Claude Managed Agents (beta) for a set of Claude API calls that includes:

- reading or archiving agents, sessions, environments or deployments
- deleting sessions or environments
- reading or deleting session resources
- reading, archiving or deleting vaults or vault credentials

One warning applies: do not archive or delete a vault or credential from the sandbox to replace it, since creating the replacement can fail with any key.